Someone who moves design work from claude.ai/design into Claude and then looks for the earlier conversation or the feedback left on it will not find either in Claude. That material remains on the standalone Claude Design site, which closes on December 14, 2026, and it is deleted some time afterward. The parts of the work that never make the move are its chats and comments.